A developer writing a slow tool for an MCP server that Claude reaches through an MCP tunnel in Claude Enterprise has four minutes, or 240 seconds, as the longest that one tool call can run. A tool needing 300 seconds in a single call would not fit. This ceiling on call length is set under the size and timeout limits for connectors.